**Bringing back a setting that compaction summarized away**

After a Claude API conversation on claude-opus-5-6 is compacted (beta header `compact-2026-09-04`), an instruction, an effort level or a tool change may need to be stated again. The next request's `messages` begin with the compaction block, continue with any turns retained after it, and then hold the new `user` message. The restatement goes directly behind that user message. Subsequent requests keep this sequence untouched and append new turns after it. The entry that carries the restatement is a `role: "system"` message.